A developer on a recipe-import tool caps how many times Claude's long replies may be continued. On a very large cookbook, the reply came back with its last part apparently missing, and the parsed result was empty. She suspected lost data.

The Anthropic Python SDK keeps that piece in a different field. With the beta `BetaAutoResumeMiddleware`, which continues turns that stop early, a block that was cut off in a turn that was not resumed sits in `incomplete_content`. It does not appear in `content`, so code that reads only `content` will miss it.

The empty result has a related cause. With `parse()` or `stream()`, `parsed_output` is `None` for an answer that is still cut off, unless a complete text block came before it. Her importer should check `parsed_output` for `None` and look in `incomplete_content` for the unfinished block.